A travel-booking company already calls the Claude API directly, under an agreement that its request data isn't retained. A new itinerary service will reach Claude through the company's Google Cloud project, and the engineer building it assumes the agreement covers that traffic as well.

It doesn't. The agreement is zero data retention (ZDR), and it was arranged for a different Anthropic organization. Setting up Claude Models on Google Cloud (Anthropic managed), the Anthropic-run Claude API accessed through Google Cloud, creates a new Anthropic organization for the project. ZDR held by any other Anthropic organization doesn't transfer to that new one.

To get ZDR for the Anthropic managed organization, the engineer contacts the company's Anthropic account representative and requests it. That conversation belongs before the move of any workload that depends on ZDR.